Suppose a Go support bot needs a standing direction, such as answering in two sentences. That direction is a system prompt, and in the Anthropic Go SDK it has its own place in the request, beside `Messages`. It is written as a slice of text blocks, even when there is just one instruction. The field of `anthropic.MessageNewParams` that receives the slice is `System`.

```go
params := anthropic.MessageNewParams{
	Model:     anthropic.ModelClaudeOpus5_6,
	MaxTokens: 1024,
	System:    []anthropic.TextBlockParam{{Text: "Answer in two sentences."}},
	Messages:  messages,
}
message, err := client.Messages.New(context.TODO(), params)
```